The crm-autopilot skill's cleanup example, in Anthropic's Small Business plugin, treats the deal stage as flag-only, meaning it is reported on but not changed. The fictional deal sits at "Proposal Sent," and no email, meeting or note suggests it has moved. The customer contact said the company would sign after its legal review, so the skill describes the stage as consistent with reality and marks the item "Flag only — no change."